**Data retention page cards and removing an EFS bucket**

The Data retention page in the Claude Console is where you take a customer-owned Amazon S3 bucket off a workspace that uses Enterprise Frontier Safeguards (EFS, in beta). Open the page for that workspace, select any card other than **Enterprise Frontier Safeguards**, and save. One of the alternatives is the **Anthropic managed** card, which by default turns Anthropic Human Review back on for the workspace.